The **Stop** button in Claude Tag sits on the working indicator at the bottom of a Slack channel thread. Selecting it makes Claude stop partway through its reply. Claude keeps the session, so the thread's context isn't lost, and it posts a line naming who stopped it. Mentioning `@Claude` in the thread has it pick up again or take a different instruction. A DM has no **Stop** button.